**Q: My Agent Skill tells Claude to use an MCP tool and I keep getting "tool not found." How should I write the tool name?**

Write the fully qualified name, which puts the server name first, then a colon, then the tool name:

```
ServerName:tool_name
```

MCP (Model Context Protocol) tools live inside named servers, and a Skill's instructions should always identify both parts. An instruction that says "use `create_issue`" gives only the tool half. Rewriting it as "Use the GitHub:create_issue tool to create issues" supplies the server as well. Go through every MCP reference in your Skill and apply the `ServerName:tool_name` format to each one, since the fully qualified form is the way to avoid "tool not found" errors.